Photo Album Builder, a MegaScenes plugin in the Claude plugin marketplace, helps a user pick 2 to 14 photos from their library. According to its listing, it then exports the chosen photos as one finished album sheet. Two layouts are offered for the sheet, grid or strip, and the exported result is saved in the user's MegaScenes account.